Anthropic's article "How to evaluate new models" makes building an eval from real work its first practice. It recommends using real-world tasks and grading them against the standard one's own people are expected to meet. It names two companies that design evals this way, Rogo and Walleye Capital. Both create tasks, reference answers, and rubrics together with domain experts who actually do the work.